A platform team lead must divide review work among three engineers and needs the same details for every risky code path in their API gateway so she can compare them.

The checklist of the Early Reachability Audit, stage 2 of the attack-surface-analysis skill in the Claude Security plugin for Claude Code, sets those details. Every inventory item records the boundaries it is early against, meaning reachable before, such as authentication; the configuration it requires, or none; its sensitivity properties; and its complexity numbers, given as figures like "complexity 41 across 212 lines with 9 allocation sites". Each item is also classified, with recorded evidence, as intended-early (its function requires running before the boundary), unintended-early (nothing about its function requires early execution) or unknown. Unknowns, where the evidence is genuinely ambiguous, are queued for the user, so some of the list will be questions for her.